`k12-check-for-understanding` is an agent skill in Anthropic's GitHub repository anthropics/k12-teacher-skills. It creates a Check for Understanding (CFU) for a math topic or standard that the teacher is about to teach or has just taught. A CFU from this skill has two parts. The first is a set of 1–3 targeted formative items whose distractors, the incorrect answer choices, come from documented student misconceptions. The second is a teacher guide that routes each likely student response to a specific next instructional step.